Enterprise security, applications, academic computing, research computing, and data and AI, the newest of the five areas, all fall under Syracuse University's Chief Digital Officer. The first person to hold that post is Jeff Rubin, a teacher at Syracuse for 30 years. He told Anthropic in a Q&A about the university's Claude rollout that his appointment had come two years earlier, and that his work with the chancellor on a digital transformation strategy had begun roughly five years earlier.